**Q: Am I right that the CDK tests in the Long-Horizon Coding Agent Demo come from the agent rather than from the project's developers?**

A: Yes. In the archived anthropics/riv2025-long-horizon-coding-agent-demo project, the agent generates the tests for the AWS CDK infrastructure. They are Jest tests located in `infrastructure/test/`, and they work by running this command and checking the CloudFormation output:

```bash
cdk synth
```

These infrastructure tests form one of the demo's three testing layers. The other two are the Playwright smoke tests of the harness (the system that runs the agent) and the frontend and backend tests that the agent writes for the generated app.